Hoping to stop users from being logged out, Hannah edits her Model Context Protocol (MCP) server so its authentication challenge tells clients to ask for long-lived access. She appends `offline_access` to the `scope` parameter of the `WWW-Authenticate` header, next to the scopes her tools need.

SEP-2207, an MCP proposal created on 2026-02-04, advises against this. MCP servers acting as OAuth 2.0 Protected Resources SHOULD NOT include `offline_access` in the `scope` parameter of `WWW-Authenticate` headers, because refresh tokens are not a requirement of the resource. Hannah should remove it and keep only the scopes needed to access her resource. Requesting a refresh token is left to the client, which may add `offline_access` itself when the Authorization Server metadata lists it. The current MCP specification is authoritative over this historical proposal.